Tripadvisor's plugin for Claude has functions for two kinds of work. One is searching for hotels in an area. The other is retrieving information: hotel details, photos, reviews, review ratings, availability, pricing, and nearby points of interest. All of these functions query the Tripadvisor hotels data through the server that the plugin provides.